**Q: Where's the switch for Anthropic Human Review on Claude Platform? And do I have to set it by hand every time someone adds a workspace?**

Go to the Data retention page at https://platform.claude.com/data-controls/retention as an Organization Admin. There you configure, per workspace, Anthropic Human Review: the review by a small Anthropic team of what automated safety monitoring finds. Allow up to 2 hours for a change to apply.

For future workspaces, set a workspace policy on the same page. The policy enforces your Anthropic Human Review settings across new workspaces.

Turning review off on Anthropic-managed storage is part of Enterprise Data Controls, which is in beta on Claude Platform. Workspaces that use Enterprise Frontier Safeguards always have review off.